Image Upscaler, the Claude marketplace plugin for enlarging images from a MegaScenes library, lists two items under "What's included". The first is Megascenes Upscale, whose entry says that it connects to megascenes.com. The second is image-upscaler, whose entry describes it as for use when a person asks for an image to be upscaled, enlarged, enhanced, sharpened or made higher resolution.